`AnthropicApiException` is one of several exception classes that the Anthropic C# SDK for the Claude API groups in the `Anthropic.Exceptions` namespace. `AnthropicRateLimitException` and `Anthropic5xxException` are there as well, along with others, so these three are not the full list. Code that catches any of them by its short name imports the namespace first.

```csharp
using Anthropic.Exceptions;

try
{
    // Claude API call
}
catch (AnthropicApiException)
{
    // handle the API error
}
```